**Code review flagged my Python service: it calls `client.beta.vaults` and `client.beta.memory_stores` for Claude Managed Agents and never sets `anthropic-beta`. Did I miss something?**

Your code is fine, because the Anthropic SDK supplies that header. Calls on `client.beta.agents`, `environments`, `sessions`, `vaults`, `deployments` and `deployment_runs` go out with `managed-agents-2026-04-01` attached. Calls on `client.beta.memory_stores.*` go out with `agent-memory-2026-07-22` instead.

So your vault calls and your memory store calls each receive the correct value without any configuration. Adding the general Managed Agents value everywhere to satisfy the reviewer would be harmful, since a memory store request carrying both headers returns a 400. Setting `anthropic-beta` by hand is for raw HTTP requests made without the SDK.